A support engineer receives logs from customers whose Linux video app reports only numbers such as 1004 or 3001. He needs to translate each into a plain reason.

The Zoom plugin's troubleshooting guide for the Zoom Video SDK on Linux lists these codes:

| Code | Name | Meaning |
|---|---|---|
| 0 | Success | Operation succeeded |
| 2 | Internal_Error | SDK method called from wrong thread (use g_idle_add) |
| 7 | Invalid_Parameter | Wrong domain, missing PulseAudio, or missing zoomus.conf |
| 1001 | Auth_Error | Authentication failed |
| 1003 | Auth_Wrong_Token | Invalid JWT |
| 1004 | Auth_Expired_Token | JWT expired |
| 3001 | Session_Join_Failed | Failed to join |
| 3008 | Session_Need_Password | Password required |
| 3009 | Session_Password_Wrong | Wrong password |

A log showing 1004 means the customer's JWT, the signed join token, has expired, while 1003 means the token is invalid. Code 3001 says the join failed.